Gareth, a freelance carpenter, has a client's long email sitting in his inbox. He asks Claude for Android, "Read what she sent and answer it," and he looks in vain for a switch that would open his mail to Claude.

There is nothing to switch on. Claude for Android does not read existing messages or emails; it only creates new content. Drafting requires no permissions, because it uses Android's sharing system.

Gareth can tell Claude in the chat what the client asked and what he wants to say back. Claude prepares the email and shows a preview. He taps the message card to open his email app, reviews the pre-filled content, makes any changes, and sends it as he normally would. Texts work the same way through his default messaging app or third-party apps such as WhatsApp. The feature is supported on all Claude plans.